Back from two weeks of leave, Ingrid, an in-house lawyer, wants her 400 unread emails sorted by urgency. She opens the Claude pane in Outlook for the first time, and the setup screen says "Your admin needs to approve access".

Sorting an inbox is triage, a feature of Claude for Outlook that looks beyond the open email. Triage, search, and free/busy lookups need a one-time approval to read the mailbox, and this message means that a Microsoft 365 administrator has to give it through Microsoft Graph consent.

Ingrid selects "Copy link for your admin" and sends the link to her Microsoft 365 administrator. After the administrator approves, she returns to the screen and selects "I've been approved". In the meantime she can select "Continue without mailbox access" to use Claude on the email she has open, while the other features stay off.